**Exactly which operations does `workspace:manage_tunnels` permit?** *Reviewing a federation rule a teammate made. I need the list before approving.*

It is the Workload Identity Federation scope for the MCP tunnels API. A token minted under a rule with `oauth_scope` set to `workspace:manage_tunnels` can do the following:

- Create, list and get tunnels.
- Archive tunnels.
- Register and archive CA certificates.
- Reveal and rotate the tunnel token.

For your review, note that revealing the tunnel token is part of the grant, alongside rotating it. If your teammate created the rule from the create-tunnel modal window in the Claude Console, they didn't pick the scope by hand: that window locks this scope on rules created from it.